# Questions about `inference.credential` in Claude Desktop

**What did the September 2026 releases add to this JSON object?** Four fields, each with an MDM key for plist or registry deployment:

| Field | MDM key | Release |
| - | - | - |
| `args` | `inferenceCredentialHelperArgs` | v2.110.0 (2026-09-15) |
| `commandWindows` | `inferenceCredentialHelperWindows` | v2.2553.0 (2026-09-17) |
| `authFlow` | `inferenceIdpAuthFlow` | v2.7032.0 (2026-09-22) |
| `oidc` | `inferenceIdpOidc` | v2.7032.0 (2026-09-22) |

**How is a helper script for Windows configured?** `commandWindows` is a string for the Windows helper script, and `args` is an array of strings holding helper script arguments.

```json
{
  "inference": {
    "credential": {
      "commandWindows": "<helper script>",
      "args": ["<argument>"]
    }
  }
}
```

**What do `authFlow` and `oidc` hold?** `authFlow` selects the identity provider sign-in flow, `browser` or `broker`. The `oidc` object describes the OpenID Connect provider. At release its fields were `clientId`, `issuer`, `authorizationUrl`, `tokenUrl`, `bearerTokenType` (`id_token` or `access_token`), `scopes`, the boolean `appendOfflineAccess`, `resource`, the integer `redirectPort`, `redirectHost` (`127.0.0.1` or `localhost`) and `additionalRedirectReferrerHosts`.

**Where did `redirectHost` come from?** Version 2.110.0 introduced it on three other sign-in objects: `bootstrapOidc`, `inferenceGatewayOidc` and `inferenceVertexWorkforceOidc`. There it names the host in the browser sign-in's redirect URI, `http://<host>:<port>/callback`, and defaults to `127.0.0.1`. The `localhost` option serves identity providers that accept nothing else.

**What can go wrong with it?** The identity provider needs exactly the URI that the app uses. Releases before v2.110.0 ignore the value and redirect to `127.0.0.1`, so sign-in against a `localhost`-only registration keeps failing there until the device updates.